**Why the `anthropic` Rust crate has two different APIs**

Rust code written for an early `anthropic` release and code written for a current one target different APIs, because the crate name changed hands. The dividing line is version 0.1.0, where Anthropic took over development with the Anthropic SDK for Rust, now in public beta. Everything up to and including 0.0.9 belongs to an earlier, community-built SDK whose author, Abdelhamid Bakhta (@AbdelStark), handed the name over to Anthropic.